**How to recover from a failed step or an interruption in the clinical-trial-protocol-skill**

The clinical-trial-protocol-skill (GitHub repository anthropics/life-sciences) drafts clinical trial protocols in steps, each driven by its own instruction file, called a subskill. Progress is stored in waypoint files under `waypoints/`, and recovery depends on them.

*When a step fails or returns an error*

1. Read the error message. The skill tells Claude to display the message that came from the subskill.
2. Answer the prompt that follows: "Retry step? (Yes/No)".
3. Choose Yes to re-run the step.
4. Choose No to stop. The current state is saved and the orchestrator, the top-level workflow that runs the steps, exits.

*When you leave partway through*

1. Stop when you need to, since the skill is designed to keep all progress in waypoint files.
2. Restart the skill at any later time.
3. Let the workflow detect the completed steps automatically. It continues from the next one.

*What makes the restart work*

Claude is instructed to update `waypoints/intervention_metadata.json` after each step. Full Protocol Mode, which covers Steps 0-5 in sequence, checks for existing waypoints and resumes from the last completed step. With no waypoints present, it begins at Step 0.

*How to see where you are*

Watch the progress indicators that the skill tells Claude to show. A full protocol run uses a line such as "Progress: 3/6 steps complete", while a research run uses one such as "Progress: 2/2 research steps complete".